The subagent tool description is the text that explains the subagent tool to Claude Fable 5.2, and it should change only if the model starts more subagents than the tasks need. Any lines in the system prompt, skills or agent files that tell the model to delegate get reviewed first. A rewrite is most useful in a harness that already invites delegation and where subagents make up a large share of token use. It is likely unnecessary when the description is plain and nothing else in the prompts asks for delegation.